**Q: What token counts do Managed Agents span events give me, and why is there no `speed` field in mine?**

In the Claude API's Managed Agents beta, token counts come in the `BetaManagedAgentsSpanModelUsage` object, which appears as `usage` on `span.outcome_evaluation_end` and as `model_usage` on `span.model_request_end`. It reports:

- `input_tokens`: input tokens consumed.
- `output_tokens`: output tokens generated.
- `cache_creation_input_tokens`: tokens used to create prompt cache.
- `cache_read_input_tokens`: tokens read from prompt cache.

`speed` is optional and present only when the fast-mode beta is active, so its absence is expected otherwise. It shows the inference speed tier the request actually ran at, `standard` or `fast` (the field also allows `null`), and it mirrors `usage.speed` on `/v1/messages`.